**The beta `create` method and the beta header: which feature asks for them**

`client.beta.messages.create` is the SDK method through which a Claude Messages API request uses a beta feature, and the request also carries that feature's beta header. In a program with async tools, where a slow tool call is first answered with `status: "running"` and completed by a later `tool_result`, both items appear only because of the other feature. Server-side `fallbacks` is one such feature, and fallback models have a rule of their own when combined with async tools. Async tools alone need neither the beta method nor a header.